No Specification Enhancement Proposal (SEP) for the Model Context Protocol (MCP) reaches formal review on its author's effort alone. A working group or the Core Maintainer group must first agree to back it, an agreement called sponsorship. The working group route is where the majority of proposals begin. Authors whose ideas fall outside the roadmap's priority areas should expect to wait longer in the queue and to meet a higher bar.